**What the executive-briefing skill asks for and what it rules out**

The `executive-briefing` skill, part of the research agent demo in Anthropic's claude-agent-sdk-demos repository, gives Claude style guidelines as two lists of five items each. Both serve the skill's BLUF principle (Bottom Line Up Front), which says to open with the conclusion and put what matters first because the executive reader is busy.

| The skill says to | The skill says not to |
|---|---|
| Use numbers and metrics where possible | Use jargon or technical terms without explanation |
| Keep sentences short and direct | Use passive voice |
| Use bullet points liberally | Include lengthy background; it should link to an appendix instead |
| Highlight decisions that need to be made | Include information that doesn't drive a decision |
| Include clear next steps with owners | Bury the recommendation |

The prohibition on technical language has a condition attached: what it rules out is jargon left unexplained. Background is likewise relocated rather than banned, since the briefing can point to an appendix that carries it.

A second set of contrasts covers how data is presented, and here the skill supplies its own examples:

| Guideline | Preferred | Avoided |
|---|---|---|
| Round numbers for readability | "$2.3M" | "$2,347,892" |
| Use comparisons that resonate | "10x faster" | "900% improvement" |

Two further data rules come without sample wording. Claude is told to set figures against benchmarks or previous periods, and to call attention to deltas, meaning the changes between values, and to trends.